**Reaching video, audio, recording, participants and chat**

Video, audio, recording, participants and chat each have their own controller interface in the Zoom Meeting SDK for Windows. Chat control is reached with `GetMeetingChatController()`, participants with `GetMeetingParticipantsController()`, video with `GetMeetingVideoController()` and audio with `GetMeetingAudioController()`. Recording control comes from `GetMeetingRecordingController()`, whose result is an `IMeetingRecordingController*`; the other four likewise return a pointer to the interface for their feature. The Windows reference in the Zoom plugin, in Anthropic's knowledge-work-plugins repository, shows all five getters as methods of `IMeetingService`.